**State after `api_key_requester_unconfirmed` in the Claude API**

`api_key_requester_unconfirmed` is the Claude API's HTTP 403 error for a request it could not confirm came from the caller's organization, which leads it to refuse a change to an API key. What is left behind depends on the operation:

- Updating an API key: the key did not change.
- Archiving a service account: the account is archived, but some of its API keys are not.
- Removing a user: the user is still a member, but may be signed out, and some of their API keys may be turned off.

The same request can safely be sent again.